**Can Alter Domus teams make their own assistants in DomusAI, or is it one generic chatbot? A concrete example would help.**

Teams can build their own. DomusAI, the internal AI assistant that fund administrator Alter Domus built with Claude, lets teams create specialist assistants for their own processes and share them. At the time of Anthropic's case study, they had built 1,575 of these. One example comes from an Alter Domus accounting team, which built a review agent to run a "Look-up" process across 4,000 GAAP statements. The case study reports that this agent saved approximately 5,000 hours, or 625 working days.